An office manager at a literacy nonprofit keeps a long word-processor questionnaire for process reviews. Staff lose their place in it, and she retypes their answers by hand before asking an AI for advice.

A workflow assessment artifact built by Claude in Claude.ai can replace that routine with an interactive form. The one Claude produced in the Claude Academy workflow improvement planner example had a visual progress bar with a percentage, plus back and continue buttons for moving between sections. It used conditional inputs, meaning checkboxes that reveal text fields when selected. An export function generated a comprehensive, formatted prompt to copy or download.

That exported prompt captured all the details entered throughout the assessment, ready to use with Claude for workflow improvement recommendations. The office manager can ask Claude for a similar artifact covering her own process.